For a platform team report, Gabriel wants to count how many replies each model produced in a set of sessions. His first attempt fills blank model names with the previous row's value.

That fill-down distorts the count. Each message from the Claude Compliance API endpoint `GET /v1/compliance/apps/sessions/local/{local_session_id}/messages` has a `model` field naming the model that served an assistant turn, as reported in the `model` field of the underlying Messages API response. It is null on user messages. It is also null on any assistant message whose `provenance`, the field describing where content came from, is set. Client-asserted history and synthetic markers were not produced by a model during the session, and for unavailable content the serving model is not known.

Gabriel should count only messages with a non-null `model` and leave the nulls unfilled.